Beta headers exist on Claude Platform so that developers can work with experimental features and new model capabilities while those are still outside the standard API. One example is `interleaved-thinking-2025-05-14`. It belongs to the Messages API and, combined with the deprecated extended thinking, gives Claude Haiku 4.5 and Claude Opus 4.5 interleaved thinking, which is reasoning between tool calls.